A video-transcoding startup keeps an internal Go command-line tool on its own domain. The developer listed it among the software to preinstall, planning for the agent to adjust Go's settings as its first action.

The order of events defeats that plan in Claude Managed Agents (beta). In a cloud environment, Go modules in the `packages` field install before the agent can set `GOPRIVATE` or `GONOSUMDB`, the Go settings that skip verification against `sum.golang.org`. Under `limited` networking, that service returns a 404 for modules outside those it fully serves, which are mostly ones on well-known public hosts.

The tool should come out of `packages` and be installed during the session. The developer adds `go.example.com` to `allowed_hosts`, and in each session the agent runs `go env -w GOPRIVATE=go.example.com` before fetching it. A module such as `golang.org/x/tools/cmd/goimports@latest` can stay in `packages`.